It is late in an on-call shift, and Oluwaseun has only a terminal open. An alert names an agent session and one strand of work inside it. He wants to see that strand's current record without writing a program.

A single curl command does it. Get Session Thread, a beta Claude API endpoint for Managed Agents, returns one execution thread of a session. With `SESSION_ID`, `THREAD_ID` and `ANTHROPIC_API_KEY` set in his shell, he runs:

```bash
curl https://api.anthropic.com/v1/sessions/$SESSION_ID/threads/$THREAD_ID \
    -H 'anthropic-version: 2026-10-21' \
    -H 'anthropic-beta: managed-agents-2026-04-01' \
    -H "Authorization: Bearer $ANTHROPIC_API_KEY"
```

The two IDs go into the path, the API key goes in as a bearer token, and the beta header names Managed Agents. This form targets the Claude API at `api.anthropic.com`; Claude Platform on AWS and Google Cloud (Anthropic managed) use other hosts and credentials. A 200 response holds the thread as JSON.